Two teams at a language-learning company disagree about retries after a refusal. The live tutor must answer the student even at full cost, while the lesson generator should stop if the discount can't be applied.

Fallback credit, a Claude Platform beta (`fallback-credit-2026-07-01`), covers both. A refusal returns a token that lets a retry on another model avoid paying to cache the conversation twice, and redemption has two modes:

| Situation | `strict` | `best_effort` |
| --- | --- | --- |
| A token check fails | 400 error, nothing billed | Served at the normal price |
| Redemption is unavailable | 529 error | Served at the normal price |

The tutor suits `best_effort`, because neither problem blocks the answer, though a continued response whose token fails still gets a 400 on models that reject prefill. The lesson generator suits `strict`, and its code should handle both the 400 and the 529 error.